Free-tier claude.ai users who want QuickDesign should use its command-line tool instead of its MCP server, the QuickDesign skill advises. The reason it offers is that adding custom connectors on claude.ai is gated by plan (Pro/Max/Team). In the skill's troubleshooting guide, this plan restriction is the probable explanation for the case where the QuickDesign connector never appears at all.